**How to place all four prompt cache breakpoints in a Claude request (Python SDK)**

A cache breakpoint is a `cache_control` field on a content block of a Claude Messages API request. A research assistant that uses tools and retrieved documents (RAG, retrieval-augmented generation) can spend all four available breakpoints so that tool definitions, static instructions, knowledge base documents and conversation history are cached as separate segments.

1. Mark the last entry in `tools`. This one marker caches every tool definition in the array.
2. Write `system` as a list of two text blocks, with instructions first and documents second, and mark both.
3. Mark the text block of the final user message.

```python
client = anthropic.Anthropic()

response = client.messages.create(
    model="claude-opus-5-6",
    max_tokens=1024,
    tools=[
        {
            "name": "search_documents",
            "description": "Search through the knowledge base",
            "input_schema": {
                "type": "object",
                "properties": {"query": {"type": "string"}},
                "required": ["query"],
            },
        },
        {
            "name": "get_document",
            "description": "Retrieve a specific document by ID",
            "input_schema": {
                "type": "object",
                "properties": {"doc_id": {"type": "string"}},
                "required": ["doc_id"],
            },
            "cache_control": {"type": "ephemeral"},
        },
    ],
    system=[
        {
            "type": "text",
            "text": "You are a helpful research assistant...",
            "cache_control": {"type": "ephemeral"},
        },
        {
            "type": "text",
            "text": "# Knowledge Base Context...",
            "cache_control": {"type": "ephemeral"},
        },
    ],
    messages=[
        {
            "role": "user",
            "content": [
                {
                    "type": "text",
                    "text": "Tell me about the Perseverance rover.",
                    "cache_control": {"type": "ephemeral"},
                }
            ],
        },
    ],
)
print(response.usage.model_dump_json())
```

Replace the placeholder text with the real instructions and documents, then read the printed usage. On the first call there is nothing to hit, so `cache_read_input_tokens` is 0 and `cache_creation_input_tokens` holds the tools, instructions, documents and conversation together. Because `input_tokens` counts only what follows the last breakpoint, and that breakpoint sits on the final user message, the value is near 0.